**Still prototyping here, and I'd love for the agent's tools to execute on my own computer instead of in AWS. Is that possible if I'm going through Amazon Bedrock?**

Yes. Claude Managed Agents on Amazon Bedrock (beta) can run a session's tools on your own machine. Your Amazon Bedrock project has a self-hosted environment ARN (Amazon Resource Name). Pass that ARN as `environment_id` when you create the session. The field is `environmentId` in the Java SDK, `environmentID` in PHP, and `EnvironmentID` in C# and Go.

The choice applies to one session. When you later want tools to run in your AWS account, create the new session with the ARN of your AgentCore Runtime or one of its endpoints in the same field.